**In `anthropic_beta_agent`, can I just write `client_tool_results = "none"` as a string to stop web_fetch using URLs from custom tool output?**

Not as a string. In the Anthropic Terraform provider, `client_tool_results` and `server_tool_results` under `web_fetch.url_sources` are nested attribute blocks. Each one expresses its setting through four optional nested attributes: `all`, `except`, `none` and `only`. The first block governs URLs from custom tools' results, and the second governs URLs from web_search and web_fetch results.

The schema lists no fields for `all` or `none`, so they are written as empty objects, while `except` and `only` hold a `tools` list:

```terraform
url_sources = {
  client_tool_results = { none = {} }
  server_tool_results = { all = {} }
}
```